Enterprise needs around IdP (identity provider) integration, OBO (On-Behalf-Of) flows and RAR (Rich Authorization Requests) reach the Model Context Protocol's Authorization Interest Group as gathered requirements. The body that collects them and feeds them in is the MCP Enterprise Interest Group. Its role ends at supplying that input: it puts forward no auth protocol changes of its own and avoids duplicating the Authorization IG's specification work.